**Too many "are you done yet?" requests**

Leila's logs show Claude Code asking her simulation server for progress every two seconds during runs that last twenty minutes. She considers throttling those requests herself.

There is a field for this. Her Model Context Protocol (MCP) server answers long calls with a task, and the task's optional `pollIntervalMs` sets the milliseconds between Claude Code's `tasks/get` status requests. Outside the cloud, Claude Code uses 2000 when the field is absent or `null`, which is the rhythm she sees. It clamps any supplied value to between 250 and 30000.

Claude Code reads the value again from each `tasks/get` response, so she should include it every time and can change it as the run proceeds, for example 20000 early and 2000 near the end. Cloud sessions and claude.ai chats follow their own intervals, and checks there can come less often than requested.